**Beginner here. I asked my Claude Managed Agents agent to save CSVs in `/mnt/session/outputs/`. I can't see that folder from my machine, so how do I get them?**

You fetch them through the `/v1/files` endpoints in two steps. First ask for the files associated with the session, passing the session ID as `scope_id`. Then download each file by its ID:

```bash
# 1. List
curl "https://api.anthropic.com/v1/files?scope_id=$SESSION_ID" \
  -H "x-api-key: $ANTHROPIC_API_KEY" \
  -H "anthropic-version: 2026-10-21" \
  -H "anthropic-beta: managed-agents-2026-04-01"

# 2. Download one file
curl "https://api.anthropic.com/v1/files/$FILE_ID/content" \
  -H "x-api-key: $ANTHROPIC_API_KEY" \
  -H "anthropic-version: 2026-10-21" \
  -o downloaded_file.txt
```

Repeat the second command for every file you want, changing `$FILE_ID` and the output name. Note that the listing carries the Managed Agents beta header and the download does not.